`webhook-id` and `reference_id` do separate jobs in the verdict log of an Inference hooks AI security server, the endpoint Claude Enterprise organizations run to allow or deny requests. `webhook-id` comes from Anthropic as a request header, equals the body's `request_id`, and serves to key and deduplicate the records. `reference_id` travels the other way: the server returns it, and it links a stored verdict to the denial recorded in the Activity Feed.